**Q: I passed on a candidate on judgment, not over anything concrete like a missing license. I assume the decline should stay vague?**

That matches the guidance. When the reason for a decline is a judgment call rather than a fact, the hiring-screener skill in Anthropic's Small Business plugin says to stay general. In its words, "Kind and vague beats specific and arguable." Specific reasons are for cases where the reason is true, factual and genuinely useful to the candidate.

One limit applies whatever the wording. The skill tells Claude never to write a reason that touches anything on its off-limits list, and that holds even when the remark is phrased as a compliment.